# Questions administrators ask about containing Claude Code mods

**Do our permission rules and hooks sandbox a mod?**
No. A mod is a plugin that runs code inside Claude Code, and none of the existing controls sandboxes it. That includes permission rules, hooks, network policy, plugin restrictions, trust prompts and safe mode. Whatever files, processes and network resources the user can reach, an allowed mod can reach.

**How do we stop `$.http.fetch` requests from all mods that users install?**
Two approaches target users' mods. The first keeps those mods from loading, through an option on the built-in guard (the policy mod that Claude Code loads ahead of users' mods) in managed settings:

```json
{
  "pluginConfigs": {
    "cc-plugin-sec-default@builtin": {
      "options": {
        "allowManagedModsOnly": true
      }
    }
  }
}
```

The second is a policy mod, your own mod that watches or refuses what other mods do. It hooks `http.fetch` and refuses requests from users' mods.

**What happens if our `http.fetch` hook fails?**
Claude Code skips the failed hook and the request goes ahead. For that reason the hook needs a `.catch` handler that also refuses the request.

**With that hook in place, is a user's mod offline?**
It isn't. The hook covers `$.http.fetch` only. A program launched through `$.process.run` falls outside it, and outside the organization's WebFetch policy, `WebFetch` deny rules, `CLAUDE_CODE_DISABLE_WEB_FETCH` and `CLAUDE_CODE_DISABLE_NONESSENTIAL_TRAFFIC`. It uses the network with the user's own access.